**Account and network needs of in-app Entra ID sign-in**

In-app Entra ID sign-in, available in Claude Code 2.1.345 and later for organizations that use the Enterprise Admin Console, has each developer sign in with a Microsoft Entra ID account. That account needs access to the organization's Microsoft Foundry resource. Both the developer's terminal and the developer's browser must be able to reach `login.microsoftonline.com`. When **Entra ID sign-in flow** is set to `device-code` or left empty, the browser must reach `microsoft.com` as well.